**A nightly pipeline that stores only conclusions**

Every night an agent for a concert-listings site reads venue calendars and writes a short list of shows to a database. Nobody looks at the page text that comes back with each response. Claude's web fetch tool, in version `web_fetch_20260318` or later, can leave it out:

```json
{"type": "web_fetch_20260318", "name": "web_fetch", "response_inclusion": "excluded"}
```

When Claude fetches from code it writes to filter pages (dynamic filtering, available with Claude 4.6 and later models and Claude Mythos Preview), `"excluded"` removes the nested `server_tool_use` and result block pairs that a completed code execution call consumed in the same response. Token usage stays the same, since Claude reads the code's output and not these blocks. Direct fetches and paused code execution calls still return full results. Azure-hosted Microsoft Foundry deployments do not support the option.